# Tagging Claude API traces with your end user

To see which of your end users a Claude API request was made for, pass the user's ID in the W3C `baggage` header of the request. Choose an ID without an email address in it, since the API discards such values to protect user privacy. An accepted ID shows up on the request's API span, meaning the OpenTelemetry span that the Claude API emits, and on the API spans under it, apart from an exception that applies to turns. The attribute that carries it is `user.id`.